The subagent panel in the Claude Code terminal sits below the prompt input and displays nested subagents, those spawned by other subagents, as a tree. Each row that still has descendants in the panel carries a `(+N)` marker, where N is the count of those descendants. Opening a row shows that subagent's siblings and its direct children, together with a path back to `main`.